**tres-asc845-swap-reprice-skill**

`tres-asc845-swap-reprice-skill` is one of the skills included in the TRES Finance Plugin for Claude Code. It reprices the legs of swap transactions under ASC 845, the accounting topic titled Nonmonetary Transactions, so that clearing accounts net to zero. The skill is intended for requests such as repricing swaps or fixing clearing account residuals.